The author of a brewery's label-copy tool pushed a bad revision of an existing skill and wants to drop just that revision, then publish a corrected one. Filling in an access request, he writes down "create" and "delete" rights for skills, since adding and removing is what he intends to do.

Those are the wrong two on Claude Models on Google Cloud (Anthropic managed). Version changes fall under a single Google Cloud IAM permission, `skills.update`, which authorizes both calls he needs:

```http
DELETE /v1/skills/{skill_id}/versions/{version}
POST /v1/skills/{skill_id}/versions
```

`skills.create` covers only `POST /v1/skills`, and `skills.delete` covers only `DELETE /v1/skills/{skill_id}`. Neither lets a caller add or remove a version, and without `skills.update` Google Cloud answers both version calls with HTTP 403. He corrects the request to name `skills.update`, which comes with `roles/claude.user` and `roles/claude.admin` but not `roles/claude.viewer`.